**The `claude-gateway-secrets-read` policy on EKS**

`claude-gateway-secrets-read` is the managed IAM policy that the Claude apps gateway AWS example attaches to the gateway's role on Amazon EKS for access to AWS Secrets Manager. It is conditional. The policy is needed only when the pods read Secrets Manager themselves, which is what happens with the Secrets Store CSI driver's AWS provider: that provider acts through the service account of the pod that mounts the secrets. An operator who creates the Kubernetes Secrets in some other way should drop the policy from the role.